Amara is building a small internal catalog of skills for colleagues who do not write code. She wants a friendly title for each row and wonders whether that title could also serve as the lookup key.

The `anthropic_skills` data source of the Anthropic Terraform provider, in public beta, gives every entry in its `items` list a `display_name`. This String is a human-readable, single-line label for the Skill, at most 255 characters long. No row will lack a title, because the label is always set: when it is omitted at creation, it is derived from the `name` in the frontmatter of the SKILL.md file.

As a key, however, it fails, since `display_name` is not unique and two Skills can share one. Amara keys on `id`, the unique identifier, and shows the label:

```hcl
data "anthropic_skills" "all" {}

output "catalog" {
  value = { for s in data.anthropic_skills.all.items : s.id => s.display_name }
}
```